Prompt cache writes on Claude Platform cost 25 percent more than base input pricing. A cache write is the step that stores content, such as an agent's tool definitions, so that later requests can reuse it at lower cost. The markup pays back on the second request that hits the cache.